**Integration Healthcare scopes in Zoom's classic OAuth list**

Integration Healthcare is a category of Zoom's classic OAuth scopes with two members. `clinical_note:read:admin` is described as "Read Clinical Notes", and `clinical_note:update:admin` is described as "Update Clinical Notes". Unlike the neighboring IM Group and Mail entries, these two come without a list of associated APIs in the Zoom plugin's classic scopes reference, found in the `anthropics/knowledge-work-plugins` repository.